**Q: I can't fact-check everything Claude tells me. Which kinds of questions are the risky ones?**

Hallucinations, where an AI model makes something up, are most likely in a few types of situations:

- You ask for specific facts, statistics or citations.
- The topic is obscure, niche or very recent.
- The question is about people or places that are real but not widely known.
- You need exact details like dates, names or numbers.

If your checking time is limited, spend it on answers from Claude or any other AI assistant that fall into these groups. A request for the publication date of a little-known researcher's paper, for instance, matches several of them at once.